**Channel and parent channel identifiers in Claude Tag workspace sources**

*I've been going through the schema for `anthropic_beta_claude_tag_slack_workspaces` in the Anthropic Terraform provider, and it looks to me like the parent channel level reuses the field name from the ordinary channel level. Am I reading that correctly?*

You are. The `sources` object says which settings level a workspace's value comes from, and under both `items.sources.model` and `items.sources.reply_mode` two of those levels expose a read-only string called `slack_channel_id`. At the `slack_channel` level it is the channel's identifier. At the `slack_parent_channel` level it is the parent channel's identifier. Each one starts with `slch_`, so neither the attribute name nor the prefix distinguishes them. The enclosing block does:

- `items.sources.model.slack_channel.slack_channel_id` identifies the channel.
- `items.sources.model.slack_parent_channel.slack_channel_id` identifies the parent channel.